Giving every employee secure access to Claude, while IT and security teams get the admin controls, management and visibility they need, is the purpose Anthropic states for one of its enterprise offerings. Staff can reach Chat, Claude Cowork and Claude Code, along with their company's own connectors. The offering that combines this employee access with administrative oversight is Claude Enterprise.